A gardening-supplies retailer wants three things from its TypeScript codebase: a plant-care chat that shows text as it arrives, a stock lookup Claude can call, and cheaper overnight rewriting of product blurbs.

The `claude-api` Agent Skill, bundled with Claude Code, equips Claude with Messages API material for each:

- TypeScript SDK documentation: installation, quick start, common patterns and error handling
- streaming patterns for chat UIs and incremental display
- tool use (function calling) guidance, including the beta tool runner where available
- offline batch processing at 50 percent cost, which suits the blurbs
- prompt caching guidance on prefix-stability design, breakpoint placement and a silent-invalidator audit
- current model IDs, context window sizes and pricing
- common pitfalls when integrating with the API

The developer asks Claude to build each feature with the Claude API. An import of `@anthropic-ai/sdk` in the code also activates the skill automatically.